**Comparison study: sending "Hello!" and reading the reply in Java, PHP and Ruby**

Anthropic's SDKs for these three languages send the same request to Claude Opus 4.6 on Amazon Bedrock's `bedrock-runtime` endpoint: model `us.anthropic.claude-opus-4-6-v1`, a limit of 1024 tokens and one user message. Each example authenticates with a Bedrock bearer token. The syntax differs in how the token limit is spelled and how the text is read.

**Ruby** uses keyword arguments throughout, with `max_tokens:` in snake case, and reads the first content block.

```ruby
client = Anthropic::BedrockClient.new(api_key: "your-bearer-token", aws_region: "us-west-2")
message = client.messages.create(
  model: "us.anthropic.claude-opus-4-6-v1",
  max_tokens: 1024,
  messages: [{role: "user", content: "Hello!"}]
)
puts message.content.first.text
```

**PHP** builds its client from two unnamed arguments, token before region. The request uses named arguments with `maxTokens:`, and the reply is read by index.

```php
$client = Bedrock\Client::withApiKey('your-bearer-token', 'us-west-2');
$message = $client->messages->create(
    maxTokens: 1024,
    messages: [['role' => 'user', 'content' => 'Hello!']],
    model: 'us.anthropic.claude-opus-4-6-v1',
);
echo $message->content[0]->text;
```

**Java** assembles a `MessageCreateParams` object first. It then streams over the content blocks and keeps the text ones instead of picking only the first. The `fromEnv()` backend reads the token from `AWS_BEARER_TOKEN_BEDROCK`.

```java
AnthropicClient client = AnthropicOkHttpClient.builder()
    .backend(BedrockBackend.fromEnv())
    .build();
MessageCreateParams params = MessageCreateParams.builder()
    .model("us.anthropic.claude-opus-4-6-v1")
    .maxTokens(1024)
    .addUserMessage("Hello!")
    .build();
client.messages().create(params).content().stream()
    .flatMap(block -> block.text().stream())
    .forEach(textBlock -> IO.println(textBlock.text()));
```

One caution covers all three languages. The newest SDK version sends API version `2026-10-21` by default, and Bedrock requests that send it to models numbered 4.6 or lower can return a 400 error. Pin an earlier SDK version for this model.